**Q: IMSS and INSS look almost identical to me. Aren't they just one set of tools in the Belvo connector?**

They are separate, and they apply to different countries. In the Belvo MCP connector for Claude, IMSS records are a Mexican source and INSS records are a Brazilian source. Each has two tools of its own. For Mexican IMSS records, the tools are `imss_list_current_employments` and `imss_list_employment_records`. For Brazilian INSS records, they are `inss_list_employments` and `inss_list_owners`. The names differ beyond the prefix: both IMSS tools refer to employment, while the INSS pair has one tool for employments and one for owners.